A disabled **Connect identity** button in Claude Tag's Google Cloud dialog can mean the admin hasn't yet confirmed how the workload identity provider filters tokens. Before confirming, check that the provider's attribute condition restricts `assertion.sub` to full subjects under the organization's **Subject prefix**, the string that starts every token's subject. The minimum is pinning `assertion.sub` to that prefix, or pinning a mapped `attribute.org` to the organization ID. Only then should the admin select **The provider's attribute condition requires the subject prefix shown above**.